The tool-call requirement for on-demand compaction concerns the final `assistant` turn in `messages`. On-demand compaction is a Claude API beta (header `compact-2026-09-04`) in which `"compaction": {"type": "summarize"}` asks for a summary of the conversation so far. When that last `assistant` turn finishes with a tool call, the results for that turn's tools have to be sent first. A compaction request made while those results are still missing is rejected by the API.